**An archived value on an open-ended tag key**

"Takes any value" has an exception in project tags, the beta feature of the Claude Admin API. When the tag key keeps a list and a particular value is archived on it, setting that value on a project is refused even though the key is otherwise unrestricted. Pick a different value and send the request again. You can recognize this case by status `400` together with the error code `tag_value_archived`.